Thirty designs come back from a run, and the protein designer reviewing them sees nearly the same bundle thirty times. In an earlier run, her two folding programs had disagreed about most candidates. The guide to Binder Gauntlet, the miniprotein binder-design skill in anthropics/life-sciences, addresses both. Single-sequence and alignment-based structure predictors often disagree, and selection that ranks on score alone can produce 30 near-identical bundles.

For disagreement, she keeps only candidates that both predictors accept in the design pose, and reports the disagreement rate. For sameness, she asks for clustering by backbone shape with a cap per cluster, and asks Claude to state the number of distinct clusters. The guide's reasoning is that thirty sequences on one backbone are one bet. The held-out check, run with a predictor kept out of the in-session screen, decides.